# Four misreadings of the bash tool in the orchestration mode example

Anthropic's Python example of an orchestration mode, a session-level switch on the Claude API that fans work out to parallel subagents, gives those agents a shell. Several assumptions about that shell turn out to be wrong.

**"Anthropic defines the tool, so Anthropic executes it."** The declaration is only a type and a name:

```python
BASH_TOOL = {"type": "bash_20250124", "name": "bash"}
```

The two custom tools, `Workflow` and `report_findings`, each spell out `name`, `description` and `input_schema`; the bash tool needs none of that schema. Execution, however, belongs to the application and happens on the local machine.

**"Commands are confined somehow."** Nothing confines them. Whatever the launching process is allowed to do, a requested command is allowed to do. The handler's docstring says so: "No sandbox: example code only."

**"Removing the API keys makes it a sandbox."** The handler does strip credentials:

```python
without_keys = ["env", "-u", "ANTHROPIC_API_KEY", "-u", "ANTHROPIC_AUTH_TOKEN"]
proc = subprocess.run(
    [*without_keys, "bash", "--norc", "-c", command],
    cwd=WORK_DIR,
    capture_output=True,
    text=True,
    errors="replace",
    timeout=BASH_TIMEOUT_SECONDS,
)
```

`env -u` drops both variables, and `--norc` skips `~/.bashrc`, which could export them again. That cleans the command's environment and leaves its permissions untouched.

**"A `cd` carries over to the next call."** The `bash_20250124` contract describes a persistent session, but the example opens a new subshell for each call for the sake of clarity. A call with `restart: true` gets the reply "Shell restarted." although no process is restarted. In production, a long-lived shell should back the tool so that working directory, environment and `restart` match the documented behavior.